**Before exposing the agent gateway publicly**

Public exposure of the gateway in the Claude Agent SDK Kubernetes hosting cookbook should wait until TLS and authentication sit in front of it, supplied by your IdP (identity provider) or API gateway. Separately, cluster nodes have to be able to pull the images, which can be arranged with `imagePullSecrets`, with IRSA/Workload Identity, or by using a public registry. The extra authentication layer matters because the gateway's built-in tenant tokens are placeholders for real credentials, stored as a static map named `GATEWAY_TENANTS`.